The `/autocompact` command in Claude Code, which sets how full the context gets before compaction, stored its value differently before v2.1.288. In those earlier versions it saved a single window that applied to every model, written as the top-level `autoCompactWindow` setting. From v2.1.288 onward, it saves the window for the current model only, under `modelSettings` in user settings.